Priya runs climate analyses with Claude Managed Agents on Amazon Bedrock. The sandbox where her agent's tools run already contains a folder of weather-station readings, and she keeps retyping its location in every opening message.

She can declare the folder when she calls the beta Create Session endpoint, `POST /anthropic/v1/sessions`. A `resources` entry with `type: "sandbox_path"` points the agent to a folder or file that the sandbox already holds:

```json
{
  "resources": [
    { "type": "sandbox_path", "path": "/opt/data/stations" }
  ]
}
```

This entry only points at the location, and nothing is mounted. The path is not checked to exist, so Priya has to confirm herself that `/opt/data/stations` is spelled correctly and is really there. The session's agent must also have the `read` tool enabled.